**Connectors vanish when another credential is active**

Akua Anderson exported `ANTHROPIC_API_KEY` in her shell for a script. Since then, her claude.ai connectors (MCP servers added in claude.ai) are gone from Claude Code's `/mcp` list, although she ran `/login` last week.

An earlier `/login` isn't enough. Claude Code fetches connectors only when the active authentication method is a claude.ai subscription login, and it skips them in each of these cases:

- `ANTHROPIC_API_KEY`, `ANTHROPIC_AUTH_TOKEN`, or `apiKeyHelper` is active.
- A third-party provider is active, for example Amazon Bedrock or Google Cloud's Agent Platform.
- The credential comes from `ANTHROPIC_PROFILE`, the federation variables, or an active Anthropic profile.
- `CLAUDE_CODE_OAUTH_TOKEN` contains a token from `claude setup-token`.

Akua's exported key matches the first case. `/status` shows which method is active; unsetting the variable and running `/login` returns her to the claude.ai account.